**My coding agent ran `ant apply` for my Claude Managed Agents files. It printed a plan, exited, and nothing got created. Bug?**

That is the intended behavior. In a normal terminal, `ant apply` asks for confirmation before creating the agent and environment. A coding agent's shell has no terminal to ask in, so the command prints the plan and stops. In that situation it applies changes only when `--yes` is passed.

Treat `--yes` as your approval, not the coding agent's: read the dry-run plan first, and have the flag added only once you say to go ahead.

```sh
ant apply --dry-run -v agents/<name>.md environments/<name>.yaml
ant apply --yes agents/<name>.md environments/<name>.yaml
```